**What Claude in Slack does with a spoken message**

Someone who records a spoken clip in Slack instead of typing can have Claude in Slack take in what was said, provided Slack has a transcript of that recording. The transcript from Slack is the thing Claude reads. This ability was reported on October 14, 2026, in the Claude Code 2.1.300 release, as Claude Tag's support for Slack voice clips.